**Orchestrator alerts fall silent when the orchestrator is down**

Within roughly 10 minutes of an orchestrator going down, the Prometheus alerts built on its own metrics quit firing, because the process that served those metrics is gone. For Claude Code self-hosted environments with on-demand runners, a public beta for Team and Enterprise plans, the affected rules include the orchestrator's sample alerts, `ClaudeOrchestratorQueueWaitHigh`, and `ClaudeOrchestratorSessionsWaiting`. Detecting the outage takes a rule that triggers on missing scrapes instead of on reported values, and the alert that does this is `ClaudeOrchestratorAbsent`.